A museum's exhibit-label agent should draw only on two scholarly catalogs. It runs on the museum's own server, and each time a label cites some other website, the developer adds another deny rule on the router. The stray citations keep appearing.

The router never sees that traffic. In Claude Managed Agents (beta), the web tools, `web_search` and `web_fetch`, run on Anthropic's servers, including when the agent uses a self-hosted sandbox (one running on infrastructure you secure). Your firewall cannot restrict them.

Each tool's domain list can. Set `allowed_domains` (Java, PHP: `allowedDomains`; C#, Go: `AllowedDomains`) on both web tools. For `web_fetch`, list only the sites the agent needs, here the two catalogs. For `web_search`, list the sites you want results from. The firewall rules remain useful for traffic that comes from the sandbox itself. On Amazon Bedrock, some settings are unavailable or have other defaults.